A workspace key on Claude Platform does not work with the Admin API workspace endpoints, and neither does any other key scoped to a single workspace. Those endpoints manage workspaces and their members at the organization level. Credentials they do accept include a Console Admin API key and an access token with the `org:admin` scope. On Claude Platform on AWS and Claude Models on Google Cloud (Anthropic managed), use the platform's base URL and credentials instead.